**One role switch for scheduled and webhook-triggered runs**

Running Claude Code autonomously in the cloud on a schedule, or when a webhook fires, requires that an Enterprise member's custom role allow them to create such routines. The capability is Scheduled tasks, and its earlier name was Routines. Check the side effects before disabling it for a role. Members also lose scheduled routines in the new unified Claude experience and scheduled tasks for Cowork in the cloud.